`content` in a Claude Messages API response is an array of blocks, not a string. Each block is an object with a `type`. Claude's written reply appears in a block whose `type` is `"text"`, and the words are in that block's `text` field. With the reply shortened, the field looks like this:

```json
"content": [
  {
    "type": "text",
    "text": "Here are some effective search strategies..."
  }
]
```